**I've got a proposal about what should happen when an MCP App gets closed and whether it sticks around afterwards. Which group would that belong to?**

Take it to the MCP Apps Working Group, which maintains the official Model Context Protocol extension for interactive user interfaces. App lifecycle is in its scope: how apps are declared, initialized, persisted, and torn down. Closing an app concerns teardown, and keeping it around concerns persistence, so both parts of your idea fit. The same area includes UI resource declaration and tool metadata. One boundary to check is whether your proposal would alter the lifecycle of the base MCP protocol itself. A change of that kind is outside this group's scope, goes through the SEP process, and is owned by the relevant group or the Core Maintainers.